**Is switching the default workspace just one setting?**

*I assumed that I'd pick a new workspace and archive the old one right after.*

Archiving comes last, because it revokes the OAuth tokens of that workspace's customers. In Linked billing (beta), requests with customers' own access tokens run in the app's default workspace. Move it in this order:

1. Confirm that the operator service account, which bills your customers, is a member of the new workspace.
2. On the **Client authentication** tab, click **Change workspace**, select the workspace, and click **Save**.
3. Wait a few minutes for the change to reach `auth.claude.com`.
4. Refresh the OAuth tokens of every customer who has a refresh token.
5. Have each customer without one approve again with the same scope.
6. Archive the earlier workspace if you no longer need it.